`id`, `created_at`, `updated_at` and `archived_at` are the read-only attributes of the `anthropic_beta_vault_credential` resource in the Anthropic Terraform provider. `id` is the credential's unique ID and takes the form `vcrd_...`. `created_at` and `updated_at` are timestamps in RFC 3339 format. `archived_at` records when the credential was archived and is null if it has not been archived. All four are strings.